# Comparing inference providers by who signs the user in

In the Enterprise Admin Console for Claude Desktop 3P, the **Credential kind** and fields on the **Connection** page follow from the provider and from which system authenticates the user. Grouping the recommended setups that way shows which ones share fields.

**IAM Identity Center.** Amazon Bedrock and Claude Platform on AWS use **Interactive sign-in** with **AWS SSO start URL**, **AWS SSO region**, **AWS SSO account ID**, and **AWS SSO role name**.

**Google accounts.** Google Cloud's Agent Platform and Claude Models on Google Cloud (Anthropic managed) use **Interactive sign-in** with **Google OAuth client ID** and **Google OAuth client secret**, taken from your own Desktop-app OAuth client. The Anthropic-managed option needs Claude Desktop 19.28495.1 or later for this in-app sign-in.

**Your identity provider.** An LLM gateway uses **Interactive sign-in**, with your issuer URL and client ID in **Gateway SSO IdP (OIDC)**. Each request carries the user's token, and the gateway validates it. Google Cloud's Agent Platform with a different identity provider than Google uses **Workforce Identity**, with **Workforce Identity audience** and **Workforce Identity IdP (OIDC)**.

**The gateway itself.** A gateway with its own sign-in, a Claude apps gateway for instance, uses **Interactive sign-in** with **Gateway SSO IdP (OIDC)** blank.

**Something already on the device.** Claude Models on Google Cloud (Anthropic managed) with the gcloud CLI uses **Cloud vendor profile**, and an empty **GCP credentials file path** means each user's gcloud sign-in applies. Bedrock Mantle uses **Helper script**, pointing to a script that prints the bearer token.